Runner registrations for a city marathon live in a database behind the organizer's firewall, with a private MCP server in front of it. The developer of a start-wave assignment agent believes she has to move the agent's code execution in-house before it can use that server.

She doesn't. Claude Managed Agents offers two independent controls. Self-hosted sandboxes (beta) decide where the agent's code runs. MCP tunnels decide how Anthropic reaches MCP servers in your network. Choosing one doesn't require the other.

Her session can therefore stay in Anthropic's cloud sandboxes and reach the private MCP server through a tunnel. The same approach suits a private MCP server placed in front of an internal API behind a firewall. Self-hosting becomes relevant only if she also wants the tool execution itself on infrastructure she controls.